Querying and mutating TRES Finance data from Claude Code is possible through six GraphQL tools: `build_query`, `execute`, `get_schema_summary`, `get_viewer`, `validate_query` and `introspect`. They are supplied by the TRES Finance MCP server, which is reached at `https://ai.tres.finance/mcp` and which the TRES Finance plugin bundles as its MCP connector.